A controller at a furniture maker collects monthly commentary from four analysts, and each writes it differently: one omits the percentage, another never says whether the overspend will recur. She wants a fixed shape for every explanation.

The variance-analysis skill in Anthropic's finance plugin (in the knowledge-work-plugins repository) gives Claude a template for each variance narrative, meaning the written explanation of a gap between actual results and a comparison figure:

```
[Line Item]: [Favorable/Unfavorable] variance of $[amount] ([percentage]%)
vs [comparison basis] for [period]

Driver: [Primary driver description]
[2-3 sentences explaining the business reason for the variance, with specific
quantification of contributing factors]

Outlook: [One-time / Expected to continue / Improving / Deteriorating]
Action: [None required / Monitor / Investigate further / Update forecast]
```

The headline fixes size, direction and basis. The Driver lines explain and quantify the cause, while Outlook and Action each take one of four options. The skill does not provide financial advice, and qualified financial professionals should review the analyses before use in reporting.